**`Invalid regex in pattern field: ...` and its three triggers**

`Invalid regex in pattern field: ...` is returned by the Claude API at request time for a strict tool, one defined with `strict: true`, whose schema has a problematic `pattern`. The `...` is text that varies. Three things cause it: a lookahead, a lookbehind, or a syntax error in the regular expression. Take out every lookahead and lookbehind, and correct whatever syntax errors remain.